**Q: I searched my project repo for `shared/evals/report/` and there's nothing. Where are the hill-climb report scripts supposed to be, and which one do I run?**

Those paths are relative to the claude-api skill's base directory, so look there and not in your app's repository. `/claude-api hillclimb` has two possible builders for its HTML report, and the choice depends on what exists on disk:

- `shared/evals/report/build-report.mjs`, the full viewer, is used whenever it is present.
- `shared/evals/report/build-report-lite.mjs`, the lite builder, is the fallback when the full viewer is absent.

Whichever one applies, run it with `node` or `bun` on the flow directory, `.claude/hillclimb/<flow>/`, once the round's eval runner has exited.